Suppose a sandboxed `gh` or `npm` command in Claude Code must still log in, yet should not be handed the actual token. The command can receive a per-session sentinel (a placeholder value) while the sandbox proxy substitutes the real value on outbound requests. That arrangement is `"mode": "mask"`. If the command should have no such variable at all in its starting environment, the choice is `"mode": "deny"`. Both modes are set per variable in the `sandbox.credentials.envVars` setting.